Depending on the customer, a point-of-sale add-on for cafés gets its Claude API key from a different place. Some installs set it on the machine, others supply it at runtime, and a few split their settings between both. The developer wants to know what the Anthropic Java SDK allows.

It supports three ways to configure a client, one for each case:

```java
// From system properties or environment variables
AnthropicClient fromMachine = AnthropicOkHttpClient.fromEnv();

// Manually, in code
AnthropicClient manual = AnthropicOkHttpClient.builder()
    .apiKey("my-anthropic-api-key")
    .build();

// A combination
AnthropicClient mixed = AnthropicOkHttpClient.builder()
    .fromEnv()
    .apiKey("my-anthropic-api-key")
    .build();
```

The first form reads settings from outside the program. The second takes the key as an argument. The third calls `fromEnv()` on the builder and adds `apiKey(...)` as well. Each café install should pick one form at startup, since an application should not create more than one client.